Telling a Claude Managed Agents agent to follow different standing instructions means changing its system prompt, and logging the outcome means reading the version on the object that comes back. In the Java example below, `agent` is the object returned earlier by `client.beta().agents().create(...)`. It supplies the ID and the current version. The beta method that applies the change is `client.beta().agents().update(...)`, used with `AgentUpdateParams`.

```java
var updatedAgent = client.beta().agents().update(agent.id(), AgentUpdateParams.builder()
    .version(agent.version())
    .system("You are a helpful coding agent. Always write tests.")
    .build());
System.out.println("New version: " + updatedAgent.version());
```